A maintainer needs to test a script that deletes Office add-in files, and the only Mac at hand is the one she uses for her real spreadsheets and slides.

The `verify` skill of the claude-for-msft-365-install plugin solves this with a fake home directory. Every macOS script in the plugin resolves Office paths from `$HOME`, so overriding that variable produces a throwaway sandbox where the destructive `--apply` paths can run without touching real Office data. The skill builds the sandbox with a `wef` folder, where manifests live, for each of Excel, Word and Powerpoint, and plants a dummy manifest:

```bash
S=<scratchpad>/sandbox
for app in Excel Word Powerpoint; do
  mkdir -p "$S/Library/Containers/com.microsoft.$app/Data/Documents/wef"
done
printf '<x/>' > "$S/Library/Containers/com.microsoft.Excel/Data/Documents/wef/aaaaaaaa-1111-1111-1111-111111111111.manifest-a.xml"

HOME=$S ./scripts/clear-addin-cache.sh
```

Prefixing each run with `HOME=$S` points the script at the sandbox instead of her own files.